**From request to escalation when an EFS status is missing**

Rule out the request first when a customer you expected to have an Enterprise Frontier Safeguards (EFS) status shows none: some `user-profiles-` betas drop `programs`, so fetch the individual user profile from the Claude API without them. Next, confirm the eligibility mark using the `platform-efs-attestation-2026-11-05` beta. An unmarked customer whom you found eligible should then be marked, but a user profile covering your whole application must not be. If the customer is marked and `programs.efs` remains `null`, your Anthropic account team takes over. Customers who apply to Anthropic directly have no mark, so only the first check applies to them.